**Worked Example: From a Large Trade to the Wallet Behind It with Polywhaler**

A researcher wants to know who has been making big bets in one category of prediction markets. She has a Polywhaler account on the Quant plan, which the Polywhaler plugin for Claude requires, and she has connected the plugin.

*First request.* She asks Claude for the largest recent trades in that category. Polywhaler calls these whale trades, and the plugin can filter them by market, category, side, size, wallet or date. The results carry Polywhaler's trade score for each Polymarket buy. For markets that have already resolved, they show how the trade did.

*Second request.* One wallet appears several times, so she asks about it. The plugin can supply that trader's record, open and closed positions, and score history.

*Third request.* She wonders whether the same person trades from other wallets. Polywhaler provides clusters of wallets that appear to be one trader, so she asks Claude to check them.

The plugin's tools for trades and wallets include:

- `get_trade`, `list_trades` and `list_wallet_trades`
- `get_wallet`, `get_wallet_positions` and `get_wallet_score_history`
- `get_wallet_clusters` and `list_clusters`
- `list_aggregated_positions`
- `add_to_watchlist`

*Cost of the session.* Usage is counted by tool call. Each call Claude makes is one request against her account's daily API quota, so if the session took five calls, five requests were spent.